**Major version bumps usually mean relearning a library. Should I set up a training session for my team before we adopt `anthropic` 1.x in Python?**

There's no new pattern to teach. Anthropic made 1.x of the Python SDK a deliberately small step from the final 0.x release, and no method was restructured. What your team knows about calling Claude through the SDK carries over.

The work is editing rather than redesign, and almost every required edit is mechanical. It comes from three sources: long-deprecated surface that was removed, the change of HTTP library from `httpx` to its fork `httpx2`, and the new Python 3.10 minimum. A list of affected call sites will serve the team better than a class, and a type checker run with 1.x installed flags nearly all of the required edits.